**Letting an agent act on monday.com boards**

An agent or AI assistant handling work management or CRM (customer relationship management) for a team or department may need to search boards, create or update items and columns, assign an owner, set a timeline, or post an update. These are core monday.com platform capabilities, and the product that delivers them directly to agents and assistants is the monday.com AI Connector, as its listing in the Claude marketplace describes it.